**Adding one more build to a translation agency's CI pipeline**

A translation agency's pipeline already builds the images for its self-hosted Claude Managed Agents deployment on Kubernetes. Project managers now want the agent to take source manuscripts into its sandbox and return translated documents, so the pipeline needs another job.

File copying, part of the Files API (in preview on self-hosted servers), relies on an extra container in each sandbox pod, and the operator builds that container's image. The job runs in the top directory of the archive for the release that is currently running. It sets `$REGISTRY`, `$TAG` and `$PLATFORM` the same way as for the deployment's other images, then builds and pushes:

```bash
docker buildx build --platform "$PLATFORM" -f kubernetes/filesync/Dockerfile -t "$REGISTRY/cma-filesync:$TAG" --push .
```

The result is the `cma-filesync` image, built from `kubernetes/filesync/Dockerfile`. The trailing dot is part of the command.